**Q: Why do my skills from claude.ai show up in Claude Code with a plain name now, without the `anthropic-skills:` prefix?**

That display change came in Claude Code 2.1.281. Skills synced from claude.ai are now shown by their short name instead of `anthropic-skills:<name>`. The change applies in four places: the `/` menu, `/skills`, `/context` and the Installed list in `/plugin`.

One condition governs it. The short name is used only when no other command uses that same name, so a synced skill whose name collides with another command does not get the shortened display.